**We run a Claude Mythos 5.1 browser agent on Amazon Bedrock. Can we move it to Claude Platform on AWS without changing the model?**

Plan on changing the model. Claude Platform on AWS lists no Claude Mythos version for the browser use tool, the `browser_toolset_20260801` toolset through which Claude drives a browser your application hosts. Claude Mythos 5.2, Claude Mythos 5.1 and Claude Mythos 5 are all missing there.

The Messages API on Claude Platform on AWS does offer the tool with the other families: Claude Fable 5.2, 5.1 and 5; Claude Opus 5.6, 5.5, 5 and 4.8; Claude Sonnet 5.6, 5.5 and 5; and Claude Haiku 5.5. To keep Claude Mythos 5.1, you can remain on Amazon Bedrock, where it is listed.